`cmek_not_approved` and `storage_not_approved` are approval errors from the Claude API's Create a Message endpoint, both with HTTP status 400. `cmek_not_approved` covers customer-managed encryption keys, while `storage_not_approved` covers keeping data in a customer-owned storage bucket. Each means that Anthropic has not approved the feature for the organization, project or user profile the request applies to, or has paused or withdrawn its approval. Contact Anthropic if the error is unexpected.